**No more AWS keys on laptops**

A data team lead, Oren, has been pasting AWS credentials into chat whenever a new analyst wants to use Claude Code with Amazon Bedrock. He would like to stop.

Claude apps gateway fits: developers sign in to a private HTTPS endpoint, and requests reach Bedrock through the gateway's IAM role, so no model credentials land on their machines. The model backend is declared under `upstreams` in `gateway.yaml`:

```yaml
upstreams:
  - provider: bedrock
    region: <your-region>
    auth: {}
```

The empty `auth: {}` selects the AWS default credential chain, which means the ECS task role on ECS, or the IRSA role on EKS. Oren sets `region` to the same value as `$AWS_REGION`, because the IAM policy's ARNs were built from that variable and need to cover the region. This layout comes from Anthropic's AWS example, a working example rather than a supported production deployment.